Marco's Claude Code mod asks for a commit message, and he has been stacking three separate one-line fields to give people room for a longer description. One `Input` element can do the job if he gives it a `rows` value of 2 or higher, which turns it into a field for several lines:

```javascript
const noop = () => {} // stands in for Marco's own callback

Input({
  key: 'note',
  label: 'Note',
  placeholder: 'Write a note',
  rows: 4,
  onSubmit: noop,
})
```

Two limits affect his teammates. The `rows` prop needs Claude Code v2.1.301 or later, and anyone on an earlier version still gets a single-line field. The extra rows also appear only in the terminal and the Desktop app. A colleague who works in the VS Code extension sees one line, whatever number Marco sets.